**Network secrets and network access in Claude Code cloud environments**

Network secrets are stored on a Claude Code cloud environment along with the hosts you list for them. Sessions in that environment can reach those listed hosts at **None**, **Limited**, or **Full** network access, because the traffic takes a path outside the session's network allowlist. Two exceptions apply. The hosts that never get the secret aren't opened this way, and with the unified HIPAA configuration applied, an Owner has to allow the host first.